One method name worried a Java developer at a parking-garage company. She wanted Claude to return permit requests with no extra fields, and `putAdditionalProperty()` sounded as if it allowed extras.

The method does a different job. For structured outputs on the Claude API, which hold the response to a JSON schema, the Claude Java SDK builds a raw schema with `JsonOutputFormat.Schema.builder()`. On that builder, `putAdditionalProperty()` adds any schema keyword: the first argument names it, and the second wraps its value in `JsonValue.from(...)`. The JSON Schema keyword `additionalProperties`, which must be `false` on every object, is one more keyword set through the same call.

```java
Map<String, Object> properties = new LinkedHashMap<>();
properties.put("plate", Map.of("type", "string"));
properties.put("overnight", Map.of("type", "boolean"));

JsonOutputFormat.Schema schema = JsonOutputFormat.Schema.builder()
    .putAdditionalProperty("type", JsonValue.from("object"))
    .putAdditionalProperty("properties", JsonValue.from(properties))
    .putAdditionalProperty("required", JsonValue.from(List.of("plate", "overnight")))
    .putAdditionalProperty("additionalProperties", JsonValue.from(false))
    .build();
```

The finished schema works with supported models such as `claude-opus-5-6`.